**I'm fairly new to the Zoom Meeting SDK on iOS. I've been calling join first and hooking up my delegates right afterwards, figuring the order doesn't matter. Some callbacks never show up, though. Is my order fine?**

No, the order should be reversed. For missing or late delegate callbacks, the iOS troubleshooting guide in the Zoom plugin for Claude (part of Anthropic's `knowledge-work-plugins` repository) says to register delegates before invoking join or start. Delegates are the objects that receive the SDK's callbacks.

The guide gives a second check for the same symptom: verify that lifecycle transitions in your app do not deallocate your coordinator or service objects. So move delegate registration ahead of the join or start call, then confirm those objects are still alive after each transition.